# How Claude reaches other sessions in Claude Desktop on 3P

Claude Desktop on third-party (3P) keeps a user's conversations on the device, and Claude can read the user's other chats and tasks there without asking first. Anything Claude reads this way joins the current conversation, which goes to the organization's inference provider.

Two mechanisms provide this access: a search and a list of tasks. Neither reaches Code sessions. Versions before Claude Desktop 19.56994.0 have only the list of tasks.

**The search** works in a chat or a task. It finds tasks, chats, and archived sessions, and it keeps projects apart. It does not find runs of scheduled tasks. Claude can also use it to list recent chats and tasks and to read one of them.

**The list of tasks** works only in a task. It finds tasks and runs of scheduled tasks, but it finds no chats and no archived sessions, and it does not keep projects apart. With Unified Claude, conversations that start from the home screen are usually tasks.

In both cases, Claude reads what the user and Claude wrote.

Access to things that other sessions made follows its own rules. In a task, Claude can find, open, and change the live artifacts, designs, and slide decks that other sessions created on the device. Claude Desktop 20.3155.0 or later allows the same in a chat, where Claude makes most of these changes without asking. It asks first in some cases, such as a live artifact that can use connectors. Before 20.3155.0, a chat reaches only the artifacts that the chat itself made.